Retail shopping assistants let end customers describe what they want in their own words. On Claude Platform, which classes an offering as promptable or non-promptable by what end customers can do, the assistant's output decides the matter. Returning matching listings from the developer's catalog makes it non-promptable, for the reason of limited output. Returning Claude's unrestricted replies alongside the catalog listings makes it promptable.